Two physicists at different institutions compare notes on fixing typos in papers that Claude drafted in LaTeX with Claude Science. One, on a Max plan, says he opens the file and starts typing. The other, on an Enterprise plan, opens hers and can't type in it right away.

Both experiences are expected. On Pro, Max, Ultra and most Team plans, a `.tex` file that Claude sends in a chat opens directly in an editor. On Enterprise plans, or whenever the file opens with an **Edit** button, changing the document takes three steps: select **Edit**, make the changes, then select **Done**.

On Team and Enterprise plans, the LaTeX editor needs **Artifacts** on, which an Owner checks under **Organization settings > Artifacts**.